Reading the firewall logs at a furniture manufacturer, network technician Aisha spots Excel users' machines contacting Anthropic's domains. This puzzles her, because the company sends all model requests through its own infrastructure.

The traffic is expected from the Claude for Microsoft 365 add-in. Even when inference (the model producing its answers) runs through an organization's own infrastructure, the add-in makes two kinds of connection: `pivot.claude.ai` loads its interface, and `claude.ai/api/` evaluates feature flags.

These connections transmit operational telemetry, such as which features are used, performance timings and error rates, so that Anthropic can maintain and improve the add-in. They do not transmit users' prompts or Claude's responses. One condition adds to the list: for members of an organization that manages the add-in from the Enterprise Admin Console, the connections also carry account details. Aisha can check how her company manages the add-in to learn whether that applies.